**Q: Claude Code asked to control VS Code on my Mac, and the prompt said "Can run commands on your computer." Other apps didn't show that. Which ones get warnings?**

When you use computer use in the Claude Code CLI, the feature that lets Claude click and type in your macOS apps, each app needs your approval per session. Apps with broad reach get an extra warning so you know what approval grants:

| Warning | Applies to |
| :- | :- |
| Can run commands on your computer | Terminal, iTerm, VS Code, Warp, and other terminals and IDEs |
| Can open, change, or delete any file, and run apps and scripts | Finder |
| Can change system settings | System Settings |

After reading the warning, choose **Allow for this session** or **Deny**.